**I've finished experimenting with self-hosted Claude Managed Agents on Docker Compose and want a totally clean slate. I ran `docker compose down --remove-orphans`, so everything's gone now, right?**

Not yet. That command deletes only the containers, and it keeps both the database and the volumes that store session files. Permanently erasing your agents, sessions, and their files takes two commands, database first and session volumes second:

```bash
docker compose down --remove-orphans -v
docker volume rm $(docker volume ls -q --filter label=cma-server.project=cma-server)
```

The first line deletes the database. The second finds the session volumes by their `cma-server.project` label and removes them. Check one thing before running these: with a custom Compose project name, export it as `COMPOSE_PROJECT_NAME` and put it in place of `cma-server` after `project=`, or you can delete another stack's data.